Reviewing a trader's position, a risk controller knows which bond is cheapest to deliver against a Bund future but needs to see how the gap between that bond and the future is worked out, and from which numbers.

The third step of `/analyze-bond-basis`, a command in the partner-built LSEG Financial Analytics Plugin in Anthropic's anthropics/financial-services repository, supplies this. The command tells Claude to take the cheapest-to-deliver (CTD) identifier returned by `bond_future_price` and call `bond_price` on it. Claude is told to extract the clean and dirty price, yield, duration, DV01, accrued interest and coupon.

With those bond analytics in hand, the command has Claude compute four figures: gross basis, invoice price, carry and net basis. The controller can find gross and net basis again in the basis calculation table of the final report.